**At what point do I hand a plugin scan problem to support?** *I'm writing our on-call runbook for the Claude Plugins API, and I want clear lines where an engineer quits uploading and escalates.*

Three situations mark the end of useful uploading:

1. A new scan of the same files ends `errored` with the same `reason`. Do not upload those files again.
2. A scan was `completed` with `unknown`, the new version you stored also reads `unknown`, and you have nothing to change in the files.
3. During release pipeline setup, a newly uploaded version gets the same result and you have nothing more to change in the files.

Contact support in each case. Your runbook can also list a scan still `processing` after your own time limit has been reached several times, where the same files should not be re-uploaded at all.